A business owner can quickly override a stockout date or a reorder quantity when the rate behind each is visible, as in "running out on the 5.8 rate, ordered on the 4.1 rate". A blanket label like "planning velocity" covers two numbers that diverge on the very items that matter most: the higher of the 7-day and 28-day rates for the date, and the 28-day rate for the quantity. Claude is therefore told to name the rate used for each figure and never to merge them under one term. This is a rule of Anthropic's inventory-planner skill, found in the small-business plugin.